**Malformed continue requests in a message thread**

A continue request in the Claude Messages API's message threads beta (header `message-threads-2026-08-12`) sends only new messages for a server-held conversation. It must name the prior response in `previous_message_id`, and it must omit `system` and `tools`; sending either one, even as `null`, is a 400. Error handling that switches on thread error codes needs a branch for these mistakes, because the 400s they produce are among the thread errors that come with no `error_code`.